**Presentations & Slides Design - Automations.app: Scope and Planning Skills**

Presentations & Slides Design - Automations.app is a plugin listed in the Claude marketplace. Its listing says it contains 23 original presentation design skills, meant for PowerPoint, Google Slides and other decks. Each skill is a named capability for one kind of presentation work.

The listing describes a range of topics that can be read in four groups. One group concerns the look of a slide: slide layouts, typography, visual systems, charts and accessible design. A second concerns content and delivery: story structure, research and speaking notes. A third concerns particular kinds of business deck: investor and sales decks, and marketing strategy. The last concerns work on a deck that already exists or is nearly done: redesign and export QA (quality assurance).

Two of the named skills deal with planning a presentation. The first, `presentation-brief`, takes a rough request for a presentation and turns it into what the listing calls a decision-ready brief. That brief settles six points: the audience, the purpose, the context, the deck type, the output format and the scope.

The second, `presentation-story-architecture`, works on the order and logic of the slides. According to the listing, it builds a coherent slide narrative, a story arc and an action-oriented slide outline. Its starting material can be authorized notes, research or a brief. A brief is therefore the output of `presentation-brief` and one of the three inputs that the listing names for `presentation-story-architecture`.